Every time Dmitri runs his homemade commit-message slash command in Claude Code, he watches the same opening move. Claude first spends a turn finding out which files changed, and only afterward begins the work he wanted. He has started running `git status` himself and pasting the output into the chat to skip that step.

The pasting is unnecessary, because slash commands in Claude Code can include inline Bash, meaning shell commands placed inside the slash command's own definition. Inline Bash pre-computes information without extra model calls. Dmitri adds `git status` to his command as inline Bash, so the state of the repository is already computed when Claude takes over.

The technique suits information that a shell command can supply ahead of time. New reusable commands are best written as skills in `.claude/skills/<name>/SKILL.md`, although the legacy `.claude/commands/` path still works.